**Choosing a TRES Finance export by what it should show**

The value to pass as `exportFormat` in a TRES Finance export depends on the view that is wanted. The tres-cost-basis skill of the TRES Finance plugin for Claude Code includes these cost-basis-related options:

- Inventory lots per wallet: `COST_BASIS_STACK_PER_ACCOUNT`.
- Inventory lots per asset: `COST_BASIS_STACK_PER_ASSET`.
- The full detail of the inventory: `COST_BASIS_INVENTORY`.
- A roll forward from period to period: `COST_BASIS_ROLL_FORWARD`.
- Records of reevaluations, which adjust the fair market value of lots at a specific point in time: `REEVALUATION`.